A ticketing company prototyped its venue-support agent in Python and is now porting the code to Go, Java, C# and Ruby services. Field names copied from the prototype don't all carry over.

The SDKs for Claude Managed Agents (beta) spell agent configuration fields differently:

| Field | Java, PHP | C# | Go |
| --- | --- | --- | --- |
| `mcp_servers` | `mcpServers` | `McpServers` | `MCPServers` |
| `allowed_domains` | `allowedDomains` | `AllowedDomains` | `AllowedDomains` |
| `blocked_domains` | `blockedDomains` | `BlockedDomains` | `BlockedDomains` |

C# and Go also capitalize `Tools`, `Model`, `System` and `Skills`, so a session's tool list is `Agent.Tools` there. The MCP field is the one to watch between those two languages: C# writes `Agent.McpServers` and Go writes `Agent.MCPServers`. Ruby has one difference of its own among these names, a trailing underscore that turns `system` into `system_`.